The `"hooks"` lock in `strictPluginOnlyCustomization`, a Claude Code managed setting, also affects tool permissions for some skills. A personal or project skill that declares `hooks` in its frontmatter loses the pre-approval that its `allowed-tools` field gives, so users see permission prompts for the tools listed there. Two cases keep the pre-approval: such a skill running in a subagent through `context: fork`, and any skill that declares no `hooks`.